**Haiku 5.5 on the slowest tasks**

Haiku 5.5 can take longer than larger Claude models on the slow end of a workload. In the Claude Cookbook's latency eval dated November 2, 2026, Haiku 5.5 at high effort had a p90, the 90th-percentile task time, of 15.7s. That was 3.9 seconds longer than Opus 5.5 at medium (11.8s) and 7.8 seconds longer than Sonnet 5.5 at low (7.9s). Its accuracy was 2.2 points higher than that of Sonnet 5.5 at low.